Renske delivers app settings to a design agency's Macs from a bootstrap server, a server whose response supplies Claude Desktop's configuration. She added a key to show project budget above the message box, yet some designers see no text and mention an approval dialog they haven't answered.

In Claude Desktop on third-party (3P), version 4.4212.0 or later, the status line comes from the `sessionStatusLine` key, which belongs in the same configuration source as the organization's other keys:

```json
{ "sessionStatusLine": { "command": "/opt/example/bin/status-line" } }
```

From a bootstrap server, the key applies only after the user approves it in a dialog, unless the device trusts the server's values without prompting. Renske asks the designers to approve it. An organization that keeps its keys in a macOS profile or the Windows registry writes this key's value there as a JSON string.